Weeks of experiments have left Viktor's Claude Code settings full of half-remembered trust entries and block rules for unattended work. The freelance backend developer is about to delete them line by line to get back to a clean start.

A subcommand does it in one step. Those entries live in the `autoMode` section, which configures the classifier that reviews tool calls in auto mode. This command removes that section from his user settings file:

```bash
claude auto-mode reset
```

It summarizes what it will remove and asks `Reset auto mode configuration to defaults?` before writing. Passing `--yes` skips the confirmation:

```bash
claude auto-mode reset --yes
```

Reset discards his customizations and changes only `~/.claude/settings.json`. If a client supplies `autoMode` rules through managed settings, or Viktor starts Claude Code with the `--settings` flag, those rules still apply afterwards.